**Can Claude draft my close commentary automatically every month?**

*I figured anything recurring should go on a schedule in Claude. Any reason not to automate variance commentary?*

Scheduled tasks do suit regular work like variance commentary or a flash report, but there's a condition. They run when no one is watching, and Claude's safety guidance says not to schedule tasks that access sensitive files. Schedule the commentary only if your team doesn't treat the budget-vs-actuals export as sensitive. If it does, skip the schedule and run your saved skill, such as `/variance-commentary`, yourself after close. When you do schedule it, check each draft against its export before you share it.